**Two features that reached Bedrock, Vertex, Foundry and telemetry-off sessions**

Users of Claude Code on Bedrock, Vertex or Foundry, and users who had telemetry disabled, were covered by two changes in version 2.1.154. They could now open the agents view with the `←←` shortcut. They were also included when a capability that had been gated by a feature flag was switched on permanently, and that capability was streaming tool execution.